**Q: How long should I let a Claude Code self-hosted runner live after I tell it to stop? Is there a number, or do I guess?**

The runner tells you. At startup, each runner logs how long it can need after `SIGTERM` to shut its sessions down cleanly. At default settings the line looks like this:

```text
This runner needs up to 80s
```

Compare that figure with your stop timeout, which is how long your process supervisor waits after sending `SIGTERM` before it kills the runner. Set the stop timeout to at least the logged time. With default flags that means 80 seconds or more, and the Kubernetes and Docker Compose recipes both use 90. This applies to runners in self-hosted environments, which are in public beta on Team and Enterprise plans.